**Troubleshooting: the evidence behind a proposed change can't be checked**

*Context.* While hill-climbing a Claude-powered app against a fixed eval, an analyzer subagent reads train-split transcripts and proposes each round's change. These problems appear when a reviewer tries to confirm its reasoning.

**Symptom: the rationale says "several cases ignored the date" and cites nothing.**
Each cited trace needs two attachments: the relevant lines quoted word for word, and the path of the trace file. Paths have the form `<vN>/traces/<case_id>_rep<k>.json`, where `vN` is the variant and `k` is the rep. Put this requirement in the analyzer's prompt. A usable citation looks like this:

```
"Your appointment is tomorrow."   v2/traces/booking_031_rep1.json
```

**Symptom: the reviewer has to hunt through the report for the right rep.**
Ask for a deep link next to each path. It selects a case, a variant and a rep, and opens that transcript in one click:

```
report.html#tab=transcript&ex=booking_031&cmp=v2&rrep=1
```

**Symptom: links were supplied, but the report came from the lite builder.**
The deep link applies only when the full viewer built `report.html`. In other setups, rely on the quote and the file path.

**Symptom: every cited case is a failure, and the diagnosis is vague.**
The analyzer lacks contrast. It should receive the train-split rows of `results.jsonl`, each holding that case's complete `grade` dict, together with the matching transcripts. Tell it to examine the lowest performers on the target metric and also a couple of the highest, so that the behavior separating them stands out.